Anthropic's `/pre-meeting` skill, found in the Claude for Financial Advisors plugin, tells Claude never to fabricate performance numbers, plan probabilities or client details in the prep document it builds for a client review. It also says what to do about a gap. When a data source is unavailable and the advisor can't provide the data, the affected part of the document is shown as pending.